**Q: "Nothing ran, not blocking: no file is covered". Did Claude Approvals look at my pull request or not?**

It didn't evaluate it. The Claude Approvals check reports who still has to approve a GitHub pull request by following the repository's policy file, `.claude/approvals.yml`. The title **Nothing ran, not blocking: no file is covered** tells you that the policy covers none of the files you changed, so no evaluation took place and the check isn't blocking you.

If someone should review those files, ask the person who maintains the policy file to cover them. You can find that person by checking who last changed `.claude/approvals.yml` on the default branch.